**Normalization in Voyage AI embeddings**

Normalization here means that Voyage AI embedding vectors have length 1. As a result, dot-product similarity and cosine similarity produce the same value, and NumPy's `np.dot` can score documents against a query in Python.

```python
import numpy as np
import voyageai

vo = voyageai.Client()
documents = ["Tea is brewed from leaves.", "Glaciers move slowly."]
query = "How is tea made?"

doc_embds = vo.embed(documents, model="voyage-4", input_type="document").embeddings
query_embd = vo.embed([query], model="voyage-4", input_type="query").embeddings[0]
similarities = np.dot(doc_embds, query_embd)
```